# How to open a second path on a Claude Tag allow entry

Suppose a Bundle has an allow entry whose only path pattern is `^/docs/`, and Claude also needs paths under `/guides/` on the same hosts. In the Claude Tag API, which is in beta and limited to Claude Enterprise organizations, a domain entry selects requests through the lists in its `match` object. Path patterns are RE2 regular expressions.

**1. Read the entry.** Call `GET /domains/{domain_id}` under `https://api.anthropic.com/v1/organizations/claude_tag/bundles/{bundle_id}` and note the current `path_patterns`.

**2. Build the complete list.** A list in an update overwrites the stored one and is not merged with it. Sending only `^/guides/` would remove `^/docs/`, so include both.

**3. Check the sizes.** Every list in `match` needs between 1 and 100 items, and a single path pattern can run from 1 to 1,024 bytes. Going outside either range produces a `400` that carries no error code.

**4. Send only what changes.** With the Python SDK:

```python
client = anthropic.Anthropic()

domain = client.beta.organization.claude_tag.bundles.domains.update(
    "apr_01Tk7mWb4XcQ9dF2yLs8Vn3e",
    bundle_id="capp_011CZkZjLP1cWxj5EtMmdgbq",
    match={"path_patterns": ["^/docs/", "^/guides/"]},
)
```

The call omits `action`, `ports`, and `methods`, and each of them keeps its value. An update can carry `match` alone, `action` alone, or the two together, and the rule for omitted fields reaches inside `match` as well.

**Editing the object from step 1 instead.** Some scripts modify the entry that they read and post it back. Trim it first. Keep `match` and `action`, drop response fields such as `id`, `bundle_id`, and `created_at`, and remove `match.condition`, because the API has no way to set a condition.